To limit how long Claude holds an Enterprise organization's conversations and projects, sign in with an Owner account on the Enterprise plan, pick a period of 30 days or longer, and then save. Choose the value carefully, because data outside the new period is deleted upon saving and cannot be recovered. This procedure configures the organization's custom data retention controls, which require the Primary Owner or Owner role.